Quick Takes on Earnings is Step 3 of the morning-note skill in Anthropic's anthropics/financial-services repository, applied when a coverage company has reported. Claude fills in a table whose rows are Revenue, EPS (earnings per share), a key metric and Guidance, with Consensus, Actual and Beat/Miss columns. An "Our Take" of 2-3 sentences then says whether the result is good or bad for the stock and whether it changes the thesis. An "Action" line states whether to maintain, upgrade or downgrade the rating and whether to adjust the price target.